**Do I have to pass a filter or an agent ID to see my Claude Managed Agents environments from PHP? And if I already know the `env_` ID, must I loop through the list to find it?**

Neither is needed. The PHP SDK's beta `environments` client has one method for each job. `list()` is called with no arguments at all, and `retrieve()` fetches a single environment directly when given its ID:

```php
// List environments
$environments = $client->beta->environments->list();

// One environment, by ID
$env = $client->beta->environments->retrieve($environment->id);
```

The ID is the `env_...` value on the object that `$client->beta->environments->create()` returned. With that ID saved, `retrieve()` is the shorter path, and `list()` suits the case where you don't have it.